`client.beta.organization.claude_tag.bundles.targets`, a beta resource of the Anthropic Python SDK, manages the targets of a Claude Tag bundle with four methods: `create`, `retrieve`, `list` and `delete`. It has no `update` method. This sets it apart from the sibling resources `bundles.credentials` and `bundles.domains`, which each include `update` as a fifth method. The four available calls, given an SDK `client` and request parameters in `params`, are:

```python
targets = client.beta.organization.claude_tag.bundles.targets

targets.create(bundle_id, **params)
targets.retrieve(target_id, bundle_id=bundle_id)
targets.list(bundle_id)
targets.delete(target_id, bundle_id=bundle_id)
```